**We have two Anthropic organizations, and the AWS account is linked under the older one. I'm an Admin in both, so surely I can transfer it myself, or unlink and relink?**

Being an Admin in the Claude Console is a role that lets you link accounts, but neither moving nor unlinking is self-service. To move a linked cloud account to a different Anthropic organization, contact your Anthropic account team or Anthropic support. Those same contacts handle unlinking, so the unlink-and-relink route also runs through them.

Removing the `AnthropicVerification` role from AWS won't help either, since the account stays linked after the verification access is gone. For future links, check the organization name at the bottom of the Verification Portal's sidebar before you start.